Claude Platform on AWS picked up two endpoints on consecutive days in June 2026, each authorized by its own IAM action.

```
GET /v1/compliance/activities
GET /v1/environments/{id}/work
```

The first is the Compliance API Activity Feed. It became available on June 9 and is authorized by `ListComplianceActivities`. The second lists the pending work for a self-hosted sandbox. It followed on June 10 and is authorized by `GetEnvironment`.